A backend engineer at a subscription-box company has already folded a subagent into the main agent, and his checkout now holds the new code. He needs more repetitions of the earlier version too, and wonders how to get them honestly.

The single-agent-loop skill from Anthropic's single-agent-loop-kit says the old side of a rerun has to run on the old code. Claude finds the commit on which the last kept variant (the version the person most recently chose to keep) was scored and checks it out in a second working copy with `git worktree add`. The eval runs in that copy, with its output pointed at the same results folder as the other variants. Claude records the commit that each rerun used, and it removes the second copy afterwards.